The fast decision tree of the Meeting SDK iOS 5-Minute Preflight Runbook, from the partner-built Zoom plugin for Claude, ends with a branch for random event behavior. The runbook attributes that symptom to listeners, the handlers that receive SDK events, and names two possible faults. Either the listeners were attached multiple times, or they were detached too early.